The Plugins API and the Analytics APIs divide plugin work in a Claude Enterprise organization between management and reporting. The Plugins API takes inventory, publishes plugins and versions, chooses the version served to members, controls who can use each plugin, downloads files for review, and checks a Git marketplace before it is connected. The Analytics APIs report usage, meaning which plugins and skills members use and how often they use them.